A mobile developer in Nairobi would like to see Anthropic demonstrate new capabilities as it happens, but a trip to the United States, Britain or Japan is out of the question for him. He asks whether he can follow along from home.

Anthropic announced that its Code with Claude developer events would be livestreamed so that people could watch from anywhere. The announcement covered all three: San Francisco on May 6, London on May 19, and Tokyo on June 10. Access to the stream required registration. Anthropic asked viewers to register and said it would send them details closer to the event. For this developer, the steps were to register for livestream access to Code with Claude, wait for those details, and watch on the date.